Priya maintains an internal dashboard for a logistics company, and she wants a dropdown that shows every allowed label under one of her organization's project tags. She also wonders whether she will have to sort the entries herself.

The beta Claude API organization reference has an endpoint for this, called List Project Tag Values. A project tag key holds a list of values, and this call returns the values on that list:

```
GET /v1/organizations/apps/project_tag_keys/{project_tag_key_id}/values
```

Priya puts the ID of the tag key she cares about in place of `{project_tag_key_id}`. The values come back ordered by their lower-case form, so capital letters do not decide the order. If the key held "beta" and "Alpha", they would be sorted as "alpha" and "beta", and "Alpha" would come first.